**What are the parameters for a transparency log consistency proof, and which can I leave off?**

`GET /v1/compliance/transparency_log/consistency`, part of the Access Transparency transparency log (beta, Compliance API), has two:

- `from` is a required integer: the tree size of the earlier signed checkpoint you hold.
- `organization_id` is an optional string.

The valid range for `from` starts at 1 and ends at the latest checkpoint's tree size, with both ends included. If the latest checkpoint has size 1207, then `from=1` and `from=1207` are accepted, while `from=0` and `from=1208` return `400`. One caution applies: if the log can no longer prove that it extends a checkpoint it once signed for you, that is a verification failure, not a usage error.